An admin who wants to pull Claude Tag spend through the Analytics API can't generate the credential alone unless that admin is the organization's primary owner. No one else can create the key, and the place to do it is `claude.ai/admin-settings/api-access`. The API itself is offered to organizations on a Claude Enterprise plan. Calls to it need an API key with a specific scope, named `read:analytics`.